An open-source maintainer has two complaints about her coding assistant's notices. One told her that her notes file had been shortened without saying how much was cut. Another reminded her at every launch that some connected services needed a login.

Claude Code 2.1.268 addressed both. The MEMORY.md truncation warning says how many lines were cut and where the cut starts, so she can open the file at that point and see which notes were affected.

The "N MCP servers need authentication" startup notice, which concerns the MCP servers that connect tools to Claude Code, changed as well. It announces each server once instead of at every launch. A quiet startup therefore does not prove a server is authenticated, since she may already have been told about it earlier.